"Is this testing whether my students understand the idea, or whether they can carry out the steps?" A substitute covering a sixth-grade math class for a month has that question about a brief check, and she also wants to confirm which year group it suits. Two rows answer her when the check was built with the `k12-check-for-understanding` skill from Anthropic's k12-teacher-skills repository. In the meta block, the labeled rows describing the check, `Grade` gives the grade the items are written for. `Rigor` is one of Conceptual, Procedural, Application or Mixed.

The skill's math reference tells Claude to let the standard's own verbs settle the label. *Understand*, *explain* and *represent* mean conceptual; *fluently*, *compute* and *solve* mean procedural; *use … to solve real-world problems* means application. A standard spanning two is Mixed.